**New to all this, so sorry if it's obvious: if I sit through the Code with Claude session on shipping a first Managed Agent, will my agent come out with subagents and memory already working?**

The session doesn't promise that. "Ship your first Managed Agent" treats subagents, vaults and memory as production features, and it says you get a roadmap to them. According to the session's description, participants leave with three things. The first is a running agent, the incident investigator built on Anthropic's Managed Agents platform. The second is the mental model for the platform's server-side loop. The third is that roadmap toward production features, with subagents, vaults and memory given as examples.